The `text` helper, available on the object that `anthropic.messages.stream(...)` returns in the Anthropic Ruby SDK, lets you iterate over just the generated text of a streamed Claude API response. It is one of several conveniences on that object, which also offers accumulation and SDK-specific events.

```ruby
anthropic = Anthropic::Client.new
stream = anthropic.messages.stream(
  max_tokens: 1024,
  messages: [{role: :user, content: "Say hello there!"}],
  model: Anthropic::Model::CLAUDE_OPUS_5_6
)

stream.text.each { |text| print(text) }
```